If a group of Claude API requests was submitted for asynchronous processing five weeks ago and nobody collected the output, the retrieval window has already passed. Output submitted three weeks ago is still within reach. The dividing line is 29 days, measured from the moment of creation, and it is the period for which the Message Batches API (`POST /v1/messages/batches`) makes a batch's results available.